**What is the hard requirement for stopping phishing in MCP URL elicitation OAuth flows?**

*I've built plenty of OAuth integrations. Give me the normative rule, and tell me whether a particular mechanism is mandated.*

The rule in the Model Context Protocol (MCP) specification, version 2026-07-28: the server **MUST** ensure that the user who started the elicitation request is the same user who completes the authorization flow. "The user who started it" means the end-user accessing the server via the MCP client.

It matters because URL mode elicitation hands back an external URL that an attacker can forward to a victim, leaving the resulting third-party tokens bound to the attacker's identity.

No single mechanism is mandated. Many can work, and the best one depends on your implementation. Whichever you choose **MUST** be resilient to an attacker modifying the elicitation URL.